**Q: Wrote a skill in Claude Code. Claude ignores it. Where do I start?**

Begin with three quick checks. First, read the `description` in the frontmatter of the skill's `SKILL.md` and see whether it contains the keywords that people would naturally use when asking for this task. Claude matches requests against that text.

Second, confirm that Claude Code knows about the skill at all. Ask this and look for its name in the answer:

```text
What skills are available?
```

Third, reword your request so that it sits closer to the description's phrasing, and see whether Claude picks the skill up then.